`tests/helpers.rs` is the one binary that holds the hand-written tests of anthropic-sdk-rust, the repository of the Anthropic SDK for Rust. Those tests are organized with a folder for each subject, and the fakes and fixtures they share are in `tests/common`. The repository's CLAUDE.md allows a test to have a file of its own in one case only, which is when the test sets process-wide state.